The `cold-start-interview` skill of Anthropic's ai-governance-legal plugin covers practices that fit none of its standard settings. Its examples are international arbitration, public international law, amicus-only work, academic consulting, a pro bono panel, tribal court, military justice and maritime. Claude is told to invite the user to describe the practice in their own words, build the practice profile from that free-form description, and flag which template fields were filled, adapted or left empty because they don't apply. The skill's reasoning: "A profile built from a forced fit is worse than a sparse profile built from what's actually true."